**I added a handler for hitting the monthly spend cap, but my rate-limit branch runs instead. What did I do wrong?**

Check the order of your branches. The Claude Messages API reports the monthly spend cap with the error code `enforced_spend_limit_reached`, and it sends that code with HTTP 429. In the Python SDK, `anthropic.RateLimitError` is the 429 branch, so listing it first makes it catch the spend-cap error as well. Move the narrow case above the broad one (latest SDK version):

```python
try:
    client.messages.create(
        model="claude-opus-5-6",
        max_tokens=1024,
        messages=[{"role": "user", "content": "Hello, Claude"}],
    )
except anthropic.EnforcedSpendLimitReachedError as e:
    print("Monthly spend cap reached:", e.api_message)
except anthropic.RateLimitError as e:
    print("Rate limited. Request ID:", e.request_id)
```

The same rule covers any error code you add later: its branch belongs ahead of every broader branch.